**Q: Someone on a forum posted what they claim is the "leaked" prompt for Claude Opus 5.6 on claude.ai. How would I tell if it's genuine?**

Compare it with the published text, since no leak is needed. The system prompt that Claude Opus 5.6 runs with on claude.ai and in the Claude apps is printed in the Claude Platform release notes, in the area for system prompts. The entry for this model is at https://platform.claude.com/docs/en/release-notes/system-prompts/claude-opus-5-6. Put the forum post next to it and check the wording. Note the scope while you compare: the published text is specifically the system prompt for Claude Opus 5.6, as used on claude.ai and in the Claude apps, so make sure the post claims to show that model on those products.